**Agent-loop efficiency**

Agent-loop efficiency is the practice of keeping context growth bounded in a multi-turn agent built on the Claude API. Most tokens in such an agent are intermediate, a means to an end. Examples include a screenshot taken to decide where to click next and a thinking block that reasons its way to a tool call. Left alone, those tokens accumulate in the input of every subsequent turn, and cost compounds with them.